Schema-valid tool arguments do not require forcing a tool call. On Claude Sonnet 5.6 or Claude Fable 5.1, where the Claude API rejects `tool_choice` `any`, a request can use `{"type": "auto"}` and still get arguments that match the tool's schema whenever `stop_reason` is `tool_use`. The setting responsible is `strict: true` on the tool. A required call together with strict arguments (`any` plus `strict: true`) is limited to models that accept forced tool use, Claude Fable 5 being one.